# Comparison: two five-member types in the Claude Messages API

`RawContentBlockDelta` and `TextEditorCodeExecutionToolResultErrorCode` each have five members in the Claude Messages API, but they are built differently. The first is a union of object types for content block deltas. The second is a set of fixed strings used as error codes for text editor code execution tool results.

| | `RawContentBlockDelta` | `TextEditorCodeExecutionToolResultErrorCode` |
|---|---|---|
| Kind of member | Object | String |
| Members | `TextDelta`, `InputJSONDelta`, `CitationsDelta`, `ThinkingDelta`, `SignatureDelta` | `"invalid_tool_input"`, `"unavailable"`, `"too_many_requests"`, `"execution_time_exceeded"`, `"file_not_found"` |

An error code is read as a single value. A delta has fields, and three of the delta objects compare as follows.

| Delta object | Value of `type` | Content field |
|---|---|---|
| `TextDelta` | `"text_delta"` | `text`, a string |
| `InputJSONDelta` | `"input_json_delta"` | `partial_json`, a string |
| `CitationsDelta` | `"citations_delta"` | `citation` |

Both `TextDelta` and `InputJSONDelta` carry a string, under different field names. `CitationsDelta` differs in that its `citation` field is itself a union, with members that include `CitationCharLocation`, `CitationPageLocation` and `CitationContentBlockLocation`.

The text editor codes have a close relative in `BashCodeExecutionToolResultErrorCode`, which also has five values. Four are common to both lists: `"invalid_tool_input"`, `"unavailable"`, `"too_many_requests"` and `"execution_time_exceeded"`. The fifth is `"file_not_found"` in the text editor list and `"output_file_too_large"` in the bash list.